**Q: Two skills in Windsor.ai for Web Analytics start with "web-analytics-" and I can't tell them apart. Which one helps me hook up my accounts, and what's the other for?**

Setup is the job of web-analytics-get-started. In the Windsor.ai for Web Analytics plugin for Claude, that skill takes you to a first answer by signing in to the Windsor.ai web analytics MCP server and connecting or reconnecting sources such as Google Analytics 4 and Google Search Console. The other, web-analytics-insights, does the analysis. It reports, ranks, compares and trends website and search performance across sources, among them Google Analytics 4, Google Search Console, Google Business Profile, Bing Webmaster Tools and PageSpeed Insights.